**Decision guide: does the Origin plugin fit the job?**

Origin appears among the plugins in the Claude marketplace on claude.com under the tagline "See what AI agents are doing across your endpoint fleet." The questions below compare a task with what the listing describes.

**Is the task one that the listing names?** It names four. A team can use Origin to investigate suspicious sessions, to audit AI usage for compliance, to hunt shadow AI (unapproved AI use inside an organization), or to build adoption reports.

**Can the task be phrased as a question about agents, users, prompts or files?** With the plugin, a user asks Claude in plain English which AI agents are running, who is using them, which prompts are being issued, and what files the agents are touching.

**Should the work stay in Claude?** The listing says that Origin shows agent activity across the fleet without the user leaving Claude.

**Does the task depend on actual, current data?** The listing claims that each answer is taken from the user's real data and describes those answers as "never inferred, never stale." A team weighing the plugin should read this as the listing's claim about its own product.

**What does Claude gain from the plugin?** Origin supplies a pair of tools, `analytics_describe_schema` and `analytics_query`.